An Anthropic federation rule decides which identity tokens map to an Anthropic service account for Claude API access under Workload Identity Federation (WIF). For a Google Cloud workload, the rule should check the Google service account in two ways: by its readable address and by its opaque numeric unique ID, which Google never reuses. The address arrives in the token's `email` claim and the numeric ID in its `sub` claim.